# How to run a tool-calling agent through the Claude Batch API in Python

The Batch API on the Claude API accepts independent, single-shot requests, so an agent whose turns depend on earlier tool results has to be reshaped first. The Claude Cookbook guide "Cost Optimization on the Claude API" (August 9, 2026) did this for an insurance-claim adjudicator running on Sonnet.

**1. Flatten the loop.** Fetch every record the agent could have requested and inline them into one user message per task. Attach only the terminal tools, meaning the tools that record a final decision.

**2. Cache the shared prompt.** Put an explicit `cache_control` breakpoint on the system block.

**3. Leave room to think.** One request now carries the whole loop's thinking, so the guide set `max_tokens` to 16,000 with adaptive thinking at medium effort. It omitted `tool_choice`, because forcing a call suppresses the thinking pass.

**4. Submit, poll and collect.** Below, `model` is the Sonnet model ID and `casefiles` maps each task ID to its pre-fetched text.

```python
import time
import anthropic

client = anthropic.Anthropic()

def run_batch(model, system_prompt, terminal_tools, casefiles):
    batch = client.messages.batches.create(requests=[
        {
            "custom_id": task_id,
            "params": {
                "model": model,
                "max_tokens": 16_000,
                "thinking": {"type": "adaptive"},
                "output_config": {"effort": "medium"},
                "system": [{
                    "type": "text",
                    "text": system_prompt,
                    "cache_control": {"type": "ephemeral"},
                }],
                "tools": terminal_tools,
                "messages": [{"role": "user", "content": text}],
            },
        }
        for task_id, text in casefiles.items()
    ])
    while client.messages.batches.retrieve(batch.id).processing_status != "ended":
        time.sleep(10)

    messages, failed = {}, []
    for res in client.messages.batches.results(batch.id):
        if res.result.type == "succeeded":
            messages[res.custom_id] = res.result.message
        else:
            failed.append(res.custom_id)
    return messages, failed
```

Results are available once `processing_status` equals `"ended"`. Each one is matched to its task by `custom_id`, and `res.result.message` is read only after `res.result.type` is confirmed as `"succeeded"`.